A 400 error on a request that sets a custom `temperature`, `top_p` or `top_k` is expected behavior when the model is Claude Opus 4.8. Only one of the three parameters needs a non-default value to trigger it. Anthropic's changelog notes that the rule already held on Claude Opus 4.7 and carries over to Claude Opus 4.8, so code that overrides these settings fails on both models.